**Q: What happened to `claude-opus-4-5-migration`?**

It was retired. The plugins README in the anthropics/claude-code GitHub repository states that "The `claude-opus-4-5-migration` plugin has been retired." That note appears alongside the explanation that Anthropic's Claude Code plugins are developed in the claude-plugins-official repository, and that the `claude-code-plugins` marketplace in anthropics/claude-code still lists them and installs them from there. Plugins are extensions that add slash commands, agents, hooks or MCP servers to Claude Code, and `claude-opus-4-5-migration` is the one that the README singles out by name as retired.